**Q: Going over Canopy's build setup. My understanding is that source maps aren't required in production builds. True, and what else does the build config ask for?**

True. The build configuration in the Canopy build plan, from Anthropic's archived `riv2025-long-horizon-coding-agent-demo` repository, lists source maps for debugging and marks them optional in production. The rest of the configuration has four items. Vite is configured for static build output. Styling uses Tailwind CSS v4 with the `@tailwindcss/vite` plugin. React Router is configured for client-side routing. The build output is optimized for CDN delivery, which the plan spells out as code splitting and minification.